# Review: a Windows rollout runbook for Claude Desktop on 3P

A colleague proposes this runbook for deploying Claude Desktop on third-party (3P), the Claude Desktop app with a managed configuration for third-party inference. The team uses a software-distribution tool other than Intune, and both steps are scheduled under the system account.

```text
Step 1 (PowerShell, system account):
Add-AppxProvisionedPackage -Online -PackagePath <path to .msix> -SkipLicense

Step 2 (Command Prompt, system account):
"%LOCALAPPDATA%\AnthropicClaude\Update.exe" --uninstall -s
```

**Step 1: approved.** Installing the `.msix` package requires administrator rights, and this command provisions it for all users of the device. Either the system account or an elevated PowerShell session is acceptable. Add a line to the user notice: everyone, including standard users, gets the app after they next sign in to Windows.

**Step 2: right goal, wrong account.** The step is needed because provisioning the `.msix` package leaves any legacy `.exe` install where it is. Anyone who opens that older install gets only tasks without the virtual machine that Claude Desktop normally runs for tasks. The removal has to be done as each affected user, though, and not from the system account or an elevated session. Move it out of the system job.

**Step 2 is also incomplete.** The per-user procedure has three parts:

1. Quit Claude Desktop first.
2. Run the `Update.exe` command shown above in a Command Prompt.
3. Wait for it to finish, then delete the folder `%LOCALAPPDATA%\AnthropicClaude` and the Start menu shortcut `%APPDATA%\Microsoft\Windows\Start Menu\Programs\Claude.lnk`.

Requested changes: split the runbook into a device job for step 1 and a per-user procedure for step 2.